Structured outputs on Claude Platform make a response follow a JSON schema, and an extraction request splits its inputs into two places. The text to read goes in the user message after a short instruction. The fields to extract come from the schema sent with the request, which in the Python SDK is a Pydantic class passed as `output_format`.

```python
import anthropic
from pydantic import BaseModel


class Invoice(BaseModel):
    invoice_number: str
    date: str


client = anthropic.Anthropic()
invoice_text = "Invoice #12345, Date: 2024-01-15"

response = client.messages.parse(
    model="claude-opus-5-6",
    max_tokens=4096,
    output_format=Invoice,
    messages=[
        {"role": "user", "content": f"Extract invoice data from: {invoice_text}"}
    ],
)
```